**Q: Six steps into replacing our beta MCP tunnel, and we had old installs on both Helm and Docker Compose. What's step seven for each?**

Step seven for a Claude Enterprise tunnel marked "This is a beta tunnel" is to delete the old credentials, once for each install of the old tunnel. What you delete depends on how the install was deployed:

- **Helm:** Delete the old install's Secret. By default it's `mcp-tunnel` in the `mcp-tunnel` namespace.
- **Docker Compose:** Delete the old install's `data/` directory, and refer to it by its full path.

In both cases, use commands that don't name `mcp-tunnel-3`, since that name belongs to the new install.